**Group chat bot: I tag each user message with `name` so the model knows who's talking. Will Claude pick that up through the OpenAI SDK?**

It won't. In Claude's OpenAI SDK compatibility layer, the message-level `name` field is ignored on `user` messages, and likewise on `developer`, `system` and `tool` messages. Since `content` is fully supported, you can put the speaker into the text:

```python
messages=[
    {"role": "user", "content": "Priya: Can we move the meeting to Friday?"},
]
```

One exception matters if you tidy up your message builder. Messages with the `function` role must include `name`, even though the layer ignores its value. Keep it on those, and expect it to have no effect on any of these roles.